**Six small business leaders on Claude, compared**

During the first leg of the Claude SMB Tour, Anthropic's tour for small business owners, leaders described what Claude did for their companies. The figures below are the speakers' own claims as Anthropic reported them.

| Speaker | Company and location | What they said |
|---|---|---|
| Pedro Rubio, Founder and CEO | Blackfyre GovCon, Washington, D.C. | What used to take him 120 hours now took five minutes. |
| Cara Roellgen, Director of Strategy and Innovation | KBSO Consulting, Carmel, Indiana | Claude is an equalizer that lets her 40-person firm do work as big as a 100- or 200-person firm. |
| Garrett French, Owner | Driller Design Co., Tulsa, Oklahoma | At 6:00 am every morning Claude looks through the CRM, prioritizes the to-do items and emails the biggest priorities, which the company calls the daily briefing. |
| Dan Ninerell, Founder | Modern Classical Chefs, South Jersey, New Jersey | He made $20,000 in a month and a half using Claude for professional proposals. |
| Bill Hood, Co-Founder | TruckingMBA, Chattanooga, Tennessee | His five-person company tells Claude the end goal, and it goes and tests and gets it right 90% of the time. |
| Kati Jo Hodges, Director of Operations | Premier Geotech and Testing, Baton Rouge, Louisiana | Integrations bring the most benefit: staff talk to Claude through Slack, it integrates with Intuit QuickBooks, and information ends up in one place. |

The speakers measured value differently. Rubio counted hours and Ninerell counted dollars. Hood gave a success rate, Roellgen compared her firm with larger ones, and French and Hodges described routines and connected tools.